The D&B Hoovers connector, according to its Claude marketplace listing, starts with company and contact intelligence and combines it with five other kinds of information: buyer intent, website activity, trigger events, news and contextual business insights. The listing says that Claude, working with this D&B Hoovers data, can help users understand "who to engage, when to engage, and why now."